**Turning a Go function into a tool for Claude**

To expose Go logic to Claude through the Anthropic Go SDK's beta tool runner, write a function that takes `context.Context` and a `jsonschema`-tagged struct, and that returns `(anthropic.BetaToolResultBlockParamContentUnion, error)`. Pair it with a tool name and description by calling `toolrunner.NewBetaToolFromJSONSchema`, then check the error that comes back alongside the tool.

```go
type GetWeatherInput struct {
    City string `json:"city" jsonschema:"required,description=The city name"`
}

handler := func(ctx context.Context, input GetWeatherInput) (anthropic.BetaToolResultBlockParamContentUnion, error) {
    return anthropic.BetaToolResultBlockParamContentUnion{
        OfText: &anthropic.BetaTextBlockParam{Text: input.City + ": 72°F"},
    }, nil
}

weatherTool, err := toolrunner.NewBetaToolFromJSONSchema("get_weather", "Get current weather for a city", handler)
if err != nil {
    log.Fatal(err)
}
```